**`Edit` tool input in a Claude Code PreToolUse hook**

`Edit` replaces a string in a file that already exists. When Claude Code fires a PreToolUse hook (a handler that runs before a tool call) for it, `tool_input` has these fields: `file_path` is the absolute path of the file to edit, `old_string` is the text to find and replace, `new_string` is the replacement text, and the boolean `replace_all` says whether every occurrence gets replaced.

```json
{
  "hook_event_name": "PreToolUse",
  "tool_name": "Edit",
  "tool_input": {
    "file_path": "/path/to/file.txt",
    "old_string": "original text",
    "new_string": "replacement text",
    "replace_all": false
  },
  ...
}
```